**Q: My claude.ai plugins show up when I run plain `claude`, but vanish when I launch through our wrapper script. Which launch options would cause that?**

Look at the flags the script passes. Plugins synced from your claude.ai account don't sync or load in a Claude Code terminal session that is:

- running in bare mode
- started with `--safe-mode`
- started with a `--setting-sources` list that leaves out `user`

The last case is easy to miss. `--setting-sources` chooses which settings sources the session loads, and the CLI has `user`, `project`, and `local` all on by default. A script that narrows the list needs to keep `user` in it:

```
claude --setting-sources user,project
```

These exclusions apply even when you signed in with `/login`.